**`ground-truth.yaml` and the first binder-gauntlet run**

`ground-truth.yaml` is the answer key for the PD-L1 sample of binder-gauntlet, a binder design skill in anthropics/life-sciences. It stays in the repository during a first run of the guide. The working folder receives `target/`, `controls/` and the user's `TOOLS.md`, the file that tells Claude how to call each tool on the machine. The user follows section 7 of the guide and afterwards scores the run against `ground-truth.yaml` and `rubric.md`.